Deleting the advisor entry from `tools` is not a reason to delete its beta header. A Messages API conversation in which the executor model consulted an advisor model still carries `advisor_tool_result` blocks from earlier turns, and the API accepts those blocks only when the header is present. Thinking blocks are a separate matter that this header does not address. The value to keep sending on such follow-up requests is `advisor-tool-2026-03-01`.